Days spent writing queries for basic analytics requests can leave data teams with mounting backlogs and business users waiting for answers. The root cause, as Anthropic's customer case study frames it, is that pulling insights from enterprise data often takes specialized SQL expertise and complex technical workflows. Letting people explore data in natural language, while customers keep their security and governance standards, was the remedy that Snowflake pursued by adding AI capabilities to its platform.